Commure uses Claude to automate clinical documentation, according to its Chief Technology Officer, Dhruv Parthasarathy. On Anthropic's healthcare solutions page he said: "With Claude's suite of LLMs, we deliver the quality to automate clinical documentation at scale, saving clinicians millions of hours annually and returning their focus to patient care." LLMs are large language models, here meaning the Claude models.